Three prefixes, `query_`, `render_` and `run_`, are each used by exactly one tool in a list of 24 on the Claude marketplace. The `query_` tool is `query_amplitude_data`, the `render_` tool is `render_amplitude_chart`, and the `run_` tool is `run_amp`. All three come with the Amplitude connector for Claude, which connects AI workflows to Amplitude's behavior analytics and experimentation platform.